**Q: What does the knowledge graph eval in claude-cookbooks actually measure, and against what?**

The Knowledge Graph Extraction Evaluation in Anthropic's claude-cookbooks repository scores two things: entity extraction and relation extraction. Both are compared against a gold set, meaning reference answers labeled by hand, stored in `capabilities/knowledge_graph/data/sample_triples.json`.

For each of the two tasks the evaluation reports precision, recall and F1. Precision is the share of extracted items that match the gold set, recall is the share of gold items that the extractor found, and F1 combines the two into one score. Entities and relations each get their own three numbers.